**Controlling which seat provisioned users get on a Claude Team plan**

A user who arrives in a Claude Team plan through JIT or SCIM provisioning lands automatically on the highest seat type that is available, which may not be the one intended for them. One correction is manual: anyone with the Admin role or above reassigns the seat in Organization settings > Members. To place users on a specific seat type from the start, enable group mappings with JIT or SCIM.